`cache_control` at the top level is optional on a message thread, the Claude Messages API beta that keeps a conversation server-side. When present, it requests prompt caching on each turn. When absent, later turns still send only the new messages, but nothing is cached unless you add cache breakpoints yourself. With the Python SDK thread helper, where `client` is an `anthropic.Anthropic()` instance:

```python
thread = client.beta.messages.thread(
    model="claude-opus-5-6",
    max_tokens=1024,
    cache_control={"type": "ephemeral"},
    system="You are a travel planner.",
)
```